Twelve tool names appear on one Claude marketplace entry, and their prefixes divide them into three groups. Seven begin with "list": `list_workspaces`, `list_brand_kits`, `list_brand_kit_competitors`, `list_personas`, `list_topics`, `list_aeo_prompts` and `list_pages`. Four begin with "get": `get_brand_kit`, `get_prompt_answers`, `get_page_details` and `get_page_prompts`. The remaining one is `query_analytics`. Together they make up the tool list shown for the AirOps plugin on claude.com.